**File reference: what a skill-creator eval round writes**

The skill-creator skill, found in Anthropic's claude-plugins-official GitHub repository, records each stage of testing a skill in a file.

**`timing.json`** sits in each run directory and has the fields `total_tokens`, `duration_ms` and `total_duration_seconds`. Its data comes from the notification that arrives when a subagent task completes, which contains `total_tokens` and `duration_ms`. That notification is the sole chance to capture the figures because they are not persisted elsewhere, so Claude is told to save them immediately, one notification at a time, without batching.

**`grading.json`** is also saved per run directory. A grader subagent produces it, or Claude grades inline. Either way the grader reads `agents/grader.md` and evaluates every assertion, a check defined for the test case, against the run's outputs.

**`benchmark.json` and `benchmark.md`** are the products of the aggregation script, which is run from the skill-creator directory:

```bash
python -m scripts.aggregate_benchmark <workspace>/iteration-N --skill-name <name>
```

For each configuration they hold pass_rate, time and tokens, with mean ± stddev and the delta.

**`feedback.json`** holds the user's review from the viewer that `generate_review.py` creates. In Cowork or headless environments, where `webbrowser.open()` is unavailable or no display exists, the script is run with `--static <output_path>` and writes a standalone HTML file in place of a server. The file `feedback.json` is then downloaded when the user clicks "Submit All Reviews", and it must be copied into the workspace directory for the next iteration to use.